After an acquisition, a veterinary reference app is moving off Amazon Bedrock, and management hasn't decided between Google Cloud and Microsoft Foundry. Lena's code resends declined questions to a second Claude model, and she is asked whether that approach rules out either destination.

It rules out neither. Retrying a refused request on another model means detecting `stop_reason: "refusal"` in application code and sending the request to the next model. It is stable on all of these platforms:

- Claude API
- Amazon Bedrock
- Amazon Bedrock (bedrock-runtime)
- Claude Platform on AWS
- Claude Models on Google Cloud (Anthropic managed)
- Claude Models on Google Cloud (Google managed)
- Microsoft Foundry

The app's current home is listed, both with and without bedrock-runtime. On Google Cloud, the choice between the Anthropic managed and Google managed offerings makes no difference to the status, and Microsoft Foundry is stable too. Lena reports that the retry design can stay.